# How to find related Anthropic SDK spans by ID

OpenTelemetry spans from the Anthropic SDK carry string ID attributes. Pick the filter from the ID that you already have.

**1. A conversation ID of your own.** Pass it with the `conversation_id` option, then filter on `gen_ai.conversation.id`. The attribute applies to every SDK span for a request, including `anthropic.messages.create`, `anthropic.messages.count_tokens`, and `anthropic.messages.batches.<method>`. The option's spelling varies by language:

| Language | Name |
| --- | --- |
| TypeScript, Java, PHP | `conversationId` |
| C# | `ConversationId` |
| Go | `option.WithOpenTelemetryConversationID()` |

If you don't pass the option, the attribute holds the ID of the session thread that the span belongs to. A span with no thread then doesn't have it.

**2. A resource ID.** Filter on `anthropic.<resource>.id`. A request span has one such attribute for each ID in the request's path and one for the ID of an object that the method creates. The name follows the path in the singular, as in `anthropic.session.id` and `anthropic.session.thread.id`.

**3. An agent or memory ID.** Use `gen_ai.agent.id` on the agent methods, `gen_ai.memory.store.id` on the memory store methods, and `gen_ai.memory.record.id` on the memory methods, where it holds the memory ID.

**4. A work item in a self-hosted sandbox.** The `anthropic.environment.work` span, which covers the handling of one work item, has `anthropic.environment.id`, `anthropic.environment.work.id`, and `anthropic.session.id` for the item's session. Filtering on `anthropic.session.id` therefore returns work spans together with request spans whose path has that session ID. To keep only failed work, add `error.type`: it equals the failed request span's value when a request ended the handling, and `client_error` for any other failure.